**Claude Code CLI: prerequisites**

The Claude Code CLI is the version of Claude Code that runs in a terminal. It has three prerequisites: an open terminal or command prompt, a code project to work with, and a form of access. Any one of three kinds of access is enough: a Claude plan that includes Claude Code, a Claude Console account, or access through a supported cloud provider.